`scv.pl.velocity_embedding_stream` draws RNA velocity streamlines, and the veloVI reference in the scvi-tools skill of Anthropic's bio-research plugin applies it to `adata_velocity`, the AnnData returned by its `run_velocity_analysis` pipeline. The streamlines sit on the UMAP basis, use the `velocity` key and are colored by `cell_type`. A second plot, Scanpy's `sc.pl.umap`, colors cells by `latent_time`, the pseudotime that comes from velocity.

```python
scv.pl.velocity_embedding_stream(
    adata_velocity,
    basis="umap",
    vkey="velocity",
    color="cell_type"
)

sc.pl.umap(adata_velocity, color="latent_time")
```